Priya sells handmade ceramic mugs online. A creator has sent her a kitchen selfie, and Priya wants a short ad in which that same woman holds one of the mugs in the same kitchen.

The QuickDesign skill, part of the quickdesign plugin in the GitHub repository anthropics/claude-plugins-community, has a reference rule for this case titled "Edit the avatar, don't regenerate it". An avatar here means a photo of a person that the user supplies: a selfie, a lifestyle photo or a portrait. When the user provides one and the setting doesn't change, the rule tells Claude to prompt the image-edit model to modify that photo rather than compose a fresh frame.

The stated reason is that compose-style prompts produce a new image inspired by the avatar and lose its lighting, grain and lo-fi authenticity. For Priya's ad, the prompt would begin "Edit @Image1", where `@Image1` is the selfie.